A developer who wants to see how URL-based, out-of-band elicitation was designed when it was accepted into the Model Context Protocol (MCP) can read the proposal that Nate Barbettini and Wils Dawson created on 2025-07-22. That Standards Track document is SEP-1036, "URL Mode Elicitation for secure out-of-band interactions". Because its status is Final, it is preserved as history and is not updated for later protocol changes. For binding requirements, the current MCP specification and its changelog take precedence over SEP-1036.